**I'm building a dashboard of my company's Claude token usage. Is `/v1/organizations/usage_report/messages` the endpoint to call?**

Not for a new build. `GET /v1/organizations/usage_report/messages`, the Claude API's Get Messages Usage Report endpoint, does return your organization's Messages API usage aggregated into time buckets, but it is marked Legacy and belongs to the legacy Usage and Cost API. For a new integration, Anthropic directs you to `GET /v1/organizations/analytics/usage` in the Usage and Cost Analytics API. If your team already has code that calls the legacy endpoint, there is a migration guide, "Migrate from the Usage and Cost API", for moving that integration over. Since your dashboard is new, start with the analytics endpoint.